**Tracing messages between threads in a multiagent Managed Agents session**

To map which thread talked to which in a multiagent Claude Managed Agents session, a client needs a destination for outgoing messages and an origin for incoming ones. The destination is in `to_session_thread_id`, found on `agent.thread_message_sent`. The origin is in `from_session_thread_id`, found on `agent.thread_message_received`. Together the two event types record the messages that cross from one session thread to another.